Who created, last updated or archived a trusted OIDC issuer, and when, can be read from `created_by_actor_id` and `created_at`, `updated_by_actor_id` and `updated_at`, and `archived_by_actor_id` and `archived_at`. The same object reports JWKS (signing key) polling in `poll_status` and `jwks_polling_disabled_at`, carries the settings `issuer_url`, `jwks`, `check_jti` and `max_jwt_lifetime_seconds`, and names the issuer with `id`, `type` and `name`. Together these make up the 200 response of Create Federation Issuer, the beta Claude API call that registers an issuer for workload identity federation.